`stop_reason: "stop_sequence"` means that Claude hit one of the custom strings listed in the `stop_sequences` parameter of a Claude Messages API request. The response's singular `stop_sequence` field holds the string that fired. In this Python SDK call, either `END` or `STOP` ends generation:

```python
client = anthropic.Anthropic()
response = client.messages.create(
    model="claude-opus-5-6",
    max_tokens=1024,
    stop_sequences=["END", "STOP"],
    messages=[{"role": "user", "content": "Generate text until you say END"}],
)

if response.stop_reason == "stop_sequence":
    print(f"Stopped at sequence: {response.stop_sequence}")
```